A bucket in the wrong AWS region fails the Claude Console's "Test setup" check for Enterprise Frontier Safeguards (EFS). The only region that passes is the one entered in the Console. Anthropic recommends us-east-1, yet someone whose Console command shows another region has to use that region instead. After running `terraform init`, the region goes in two places, the `AWS_REGION` environment variable and the `region` variable:

```bash
AWS_REGION=us-east-1 terraform apply -var "bucket_name=<bucket name>" \
  -var "organization_id=<organization id>" -var "region=us-east-1"
```

This command is written for bash or zsh. Press "Test setup" after this apply of the EFS Terraform file has finished.